Long Session is a plugin listed on the Claude marketplace at claude.com/marketplace/plugins/long-session. Its listing describes three jobs. The plugin tells Claude to write a handoff when the context passes a token threshold, a handoff being a document that lets a fresh Claude Code session continue the work. It also checks CLAUDE.md and skill files against size budgets. Finally, it adds a measured git and handoff board at session start.